**How a fork PR could steal an MCP Registry token**

Code from an untrusted fork can get hold of the token that publishes to the MCP Registry (preview) when it executes in a job carrying the base repository's secrets. Restricting the GitHub environment to certain branches is no defense, because the run's ref remains the base branch; a required reviewer is the one environment control that helps. The configuration that creates this exposure, and which must never be used for publishing, is a `pull_request_target` workflow that checks out PR-head code.